**Claude 3.5 Sonnet as judge: substance over wording**

Claude 3.5 Sonnet, acting as judge in the recorded run of the Claude Cookbook guide "Retrieval augmented generation" (July 2, 2024), graded answers on their substance and not on their wording. It repeatedly marked a Generated Answer (the RAG pipeline's output) correct when that answer was phrased differently from the reference Correct Answer, used another format such as bullet points, or added elaboration. Two conditions applied in those cases: the answer kept the reference's critical information, and it did not contradict the reference.